**150 seconds, up from 90**

So that fewer finished results would be lost, Claude Code 2.1.326 extended the time a long browser call is given to respond from 90 seconds to 150 seconds. The call concerned is `browser_batch`, which is part of Claude in Chrome. Anthropic listed the change among the release's improvements.